**Q: In the math `lesson.json` for Anthropic's `k12-lesson-plan-creation` skill, I figure a key named `shared.misconceptions` renders as a table automatically. Correct?**

Not correct, because there is no special-case rendering by key name. `shared.vocabulary`, `shared.misconceptions` and `shared.look_fors` are each registered as the block to be rendered: a `table` for misconceptions and a `list` for look-fors.

Practice problems have their own shape. Each gets its own key, `shared.p1`..`pN`, holding `{student: <prompt text>}`. A problem can optionally add `{teacher: <what to watch for on this item>}` and `stimulus: [blocks]`, such as a `data_table` or a `number_line`. `shared.exit_ticket` is separate, and its prompt must be a fresh item, never a duplicate of a practice problem.